**Tracking subagent state from a single stream**

A client that needs to know which subagents exist and what state each is in can read the session-level stream of a Claude Managed Agents (beta) multiagent session. A new thread, meaning an agent's own isolated conversation, is announced by `session.thread_created`. Later changes appear as `session.thread_status_running`, `session.thread_status_idle`, `session.thread_status_rescheduled` or `session.thread_status_terminated`. To match an event to its thread and agent, use the `session_thread_id` and `agent_name` fields, which all five payloads contain.